**Minutes: architecture review of Access Transparency (illustrative)**

*Topic:* whether and how to obtain Access Transparency, the Claude Platform feature that writes an event to the Compliance API Activity Feed when Anthropic personnel view covered prompts and responses.

**Item 1: dependency on encryption keys.** An attendee asked whether customer-managed encryption keys (CMEK) must come first. They need not, since Access Transparency operates without CMEK. The group noted two links. Attaching a key can switch Access Transparency on, and under CMEK a safety preservation of content outside the key produces its own `cmek_preserve` event on the same feed.

**Item 2: the product that serves outside users.** One business unit passes Claude through to its own end users, which makes it a platform deployment. Such deployments cannot get the feature by asking for it, although attaching a customer-managed key can enable it. A platform that offers Enterprise Frontier Safeguards to its customers follows separate guidance on when and where the feature turns on.

**Item 3: expected effect.** A proposal described the feature as limiting Anthropic's reach. The wording was struck, because Access Transparency logs access and does not permit or block it.

**Item 4: history.** Dependable coverage begins at enrollment and applies to human access to content written to the Claude API from that date onward. Events about earlier content might show up, but retroactive coverage is not guaranteed. Up to 2 hours may also pass between enablement and coverage.

**Actions.** All three go to the Anthropic account representative: confirm whether the feature is already enabled, request it for the internal applications, and discuss the platform unit's use case.